**Must I hand-write the loop for Claude's browser calls in TypeScript?**

*I've built manual tool loops before and was about to write a big switch over every browser action.*

You can, but that is the manual alternative. In TypeScript, and in Python as well, the recommended first step is the SDK's browser toolset class, which is in beta and which the SDK's tool runner can drive. Its guide is at `https://platform.claude.com/docs/en/agents-and-tools/tool-use/browser-use-sdk.md`.

If you handle the browser use tool's calls yourself, the protocol becomes your job: run the calls in order, answer each one with a `tool_result` carrying `"toolset_name": "browser"`, and mark failed and skipped calls with `is_error: true`. On either route, the browser is one that your application runs.